**Hey! We've got a TypeScript API and a PHP app, both about to use Claude Platform on AWS. Could one shared config file use the same option names for both?**

It could, because those two SDKs spell their Claude Platform on AWS options identically, in camelCase: `apiKey`, `awsAccessKey`, `awsSecretAccessKey`, `awsProfile` and `awsRegion`. Watch the secret: it is `awsSecretAccessKey`, with "Access" in the middle, unlike Python's `aws_secret_key`.

The client names and installs differ. TypeScript's client is `AnthropicAws`:

```bash
npm install @anthropic-ai/aws-sdk
```

PHP's client is `Anthropic\Aws\Client`, and its install pulls in the AWS SDK for PHP alongside Anthropic's package:

```bash
composer require anthropic-ai/sdk aws/aws-sdk-php
```

Both clients are in beta.